**Q: I've been reading through the CoCounsel Legal plugin and I'm curious about the display side. How is Claude supposed to show the list of steps that Westlaw Deep Research plans to take?**

Those steps are the `research_plan`, and the `cocounsel-legal:deep-research` skill tells Claude to render it as a markdown unordered list while the research is being polled. Each item goes on its own line, and each line is prefixed with '- ', so the steps display with clear visual separation. Claude is also told to insert a blank line before and after the list so it renders cleanly. With placeholder text, the layout looks like this:

```
Text before the list.

- First step
- Second step

Text after the list.
```